A used-car marketplace prices trade-ins with an agent on Claude Managed Agents, and that agent can seek guidance from a stronger model. The engineer in charge would like to cap how often it asks and how long the answers run, and looks for fields to add beside the model name.

Those fields don't exist there. The Managed Agents advisor (beta) is switched on in the agent's `multiagent` block like this:

```
"advisor": {"type": "enabled", "model": ...}
```

That setting accepts no `max_uses`, no `max_tokens` and no `caching`. The three options belong to the Messages API form of the feature, the advisor tool of type `advisor_20260301` (also beta, header `advisor-tool-2026-03-01`), which goes in a request's `tools`. If the engineer needs those options on the advisor, the Messages API is the product that offers them.